**Q: With the LSEG Financial Analytics Plugin, I think fixed income reference data and cashflows come from YieldBook, while analyst estimates come from a different domain. Is that so?**

Yes, that is how the LFA MCP Server, the plugin's connection to LSEG data, divides them. YieldBook covers fixed income reference data, cashflows, scenarios and risk analytics. Analyst estimates fall under Quantitative Analytics, along with company fundamentals, equity prices and macro data. A third domain, Time Series, covers historical pricing summaries. These are three of the server's nine domains. The plugin is in Anthropic's anthropics/financial-services repository.